`pause`, `unpause` and `archive` are the methods on `client.beta().deployments()` that change the state of a Managed Agents deployment in the Anthropic Rust SDK's beta API. Each one sends a POST to the deployment's path, `/v1/deployments/{deployment_id}`, with the method's own name appended as `/pause`, `/unpause` or `/archive`. Awaiting any of the three returns a `BetaManagedAgentsDeployment`.

```rust
client.beta().deployments().pause(pause_params).await     // DeploymentPauseParams
client.beta().deployments().unpause(unpause_params).await // DeploymentUnpauseParams
client.beta().deployments().archive(archive_params).await // DeploymentArchiveParams
```